**Can I use Get Bundle Plugins as a health check for which plugins actually load in Claude Tag?**

No. In the Claude Tag API (beta, Claude Enterprise organizations only), Get Bundle Plugins returns everything the Bundle holds in one unpaginated response, and nothing in it says whether a plugin loads. Being listed only means the Bundle stores the entry.

Expect three kinds of surprising entries. Some plugins were hidden from members after being added. Others have stopped loading because they were deleted, withheld by content scanning, or hidden along with their marketplace. A third kind was stored through claude.ai and isn't a plugin ID at all.

You don't need to filter any of these out before an update, because the API lets you send them back unchanged.